A radio station archives the history of its bulk show-notes jobs into a database. The developer wants to write twenty jobs, commit, log the position and only then continue, instead of streaming through everything in one loop.

Iterating a `list()` result in the Anthropic Python SDK auto-paginates, but the returned page can also be driven by hand. It offers the methods `has_next_page()`, `get_next_page()` and `next_page_info()`, plus two attributes: `data`, the items on the current page, and `last_id`, the cursor. For Message Batches, Claude's asynchronous groups of Messages API requests, the archive loop looks like this:

```python
page = client.messages.batches.list(limit=20)
while True:
    for batch in page.data:
        print(batch.id, batch.processing_status)  # write to the database here
    print("cursor:", page.last_id)
    if not page.has_next_page():
        break
    page = page.get_next_page()
```

Reading `data` is right in this loop because the code wants one page at a time and requests the next page itself.